**Q: Is there a repeatable procedure for clearing the abstract class error on Zoom Meeting SDK listeners? I'd like to hand one to my team.**

The Zoom plugin's Windows Meeting SDK guide gives four steps for "cannot instantiate abstract class", the error raised when pure virtual method implementations are missing:

1. Read the compiler error carefully, because it lists the missing methods.
2. Look up the signature of each method in the SDK header file.
3. Add the method to both your .h and .cpp files.
4. Use the `override` keyword to catch signature mismatches.

For an auth listener, the header to check is `SDK/x64/h/auth_service_interface.h`. Parameter names may differ from those in the header, but types and order must match exactly.